**Plaintext `secrets.json` on the MCP Inspector volume**

`secrets.json` is plaintext when the MCP Inspector Docker container has a volume on `/home/node/.mcp-inspector` and no key. The file then receives every OAuth token acquired, every client secret saved, and every saved `env:` value of a stdio server (an MCP server that the Inspector spawns as a process). Root can read it, as can every member of the host's `docker` group and anyone who obtains a backup, snapshot or copy of the volume.